A deployment agent for a mobile game backend is told, "Publish the build if the tests pass." The developer asks whether text coming back from the test tool or from a webpage could push the server into permitting the publish step.

Under the `auto` permission policy in Claude Managed Agents (beta), the server evaluates each call partly against your intent. Four things don't count as intent: a tool result, a fetched webpage, an MCP server's response, and a message between session threads. The server can still read them as part of the session, and their content can influence a later decision.

Her instruction shows how. A `user.message` event set a condition, and a tool result can count as evidence that the condition is met. A false "tests passed" result can therefore lead the server to allow the call. If a person must review publishing first, she should set `always_ask` on that tool.